**Can a 5.1 model advise a 5.2 model?**

No. Pairing a Claude Mythos 5.2 or Claude Fable 5.2 executor (the model that asks for advice) with Claude Mythos 5.1, Claude Fable 5.1 or any other model outside the 5.2 pair ends in HTTP 400 with the error type `invalid_request_error`. An advisor may never be less capable than the executor it serves, and these two executors accept advice only from Claude Fable 5.2 or Claude Mythos 5.2. This pairing requirement belongs to the advisor tool, a beta feature.